# Choosing query parameters for List Workspace Members

The Claude API lists a Workspace's members at `GET /v1/organizations/workspaces/{workspace_id}/members`. Three optional query parameters shape what comes back: `after_id`, `before_id` and `limit`. The first two are cursors, meaning object IDs that mark a position in the list, and the third is a page size. Choose among them by what you need from the request.

**You are making the opening request and have no position yet.** Send neither cursor. None of the query parameters is required.

**You hold an object's ID and want what follows it.** Use `after_id`. The endpoint returns the page of results located immediately after that object, which suits a "next" button or a loop that collects all members.

**You hold an object's ID and want what precedes it.** Use `before_id`. The page you receive is the one immediately before that object, which suits a "previous" button.

**You want shorter or longer pages.** Set `limit` to the number of items per page. Its range is `1` to `1000`, and leaving it out gives `20`. A table that shows ten rows at a time can send `limit=10`, while an export that aims for few requests can send `limit=1000`.

| Goal | Parameter |
|---|---|
| Move forward from an object | `after_id` |
| Move backward from an object | `before_id` |
| Change the page size from 20 | `limit` |

Position and size are separate questions: the cursor says where the page sits, and `limit` says how many items it holds.